Start tracing where a request failed if a test tool call through your Claude Enterprise MCP tunnel leaves no trace in the proxy log, or leaves an unexpected response there. On Docker Compose, that log belongs to `mcp-proxy`. The expected values are `200` or `202` for a working tunnel and `401` before the member signs in to the connector. A missing `request completed` line, or any other `status` for the call, leaves the tunnel unverified.